**I was about to write a Java bootstrap class that provisions our Claude Managed Agents agents and environments. That's the standard way, right?**

It's supported, but it isn't the recommended default. The preferred approach is to describe agents and environments in files, keep those files under version control, and sync them with `ant apply`, a command of Anthropic's `ant` CLI. Your Java code then only starts sessions using the stored agent ID.

Calls such as `client.beta().agents().create` and `client.beta().environments().create` are meant for cases where you must provision programmatically. If that describes your situation, the bootstrap class is a reasonable home for them, provided it runs as setup. In production, the create call does not belong in the request path.